Claude Tag is one of the Claude-powered tools that Anthropic provides to all of its employees in addition to live and online instruction. Anthropic says these tools ensure that staff get instant answers to virtually any question related to the company, their job, or their specific onboarding plan. The company also runs Claude-moderated Slack channels for IT, legal, and benefits, which it says let people focus on what matters most.